**GitHub integration: example questions**

Claude's GitHub integration lets you ask questions whose answers depend on the code you added to a chat or project. Two examples:

* Explain how request authentication works in this repository
* Where is the retry logic, and what happens when it gives up?

Claude works from file names and file contents, since commit history, pull requests, issues, and repository metadata aren't visible to it through the integration.